**Padding line 100 in a memory file**

Line 100 is written as three spaces, `100`, a tab and the text, since line numbers are right-aligned in a column 6 characters wide and counted from 1. Above the lines goes the header "Here's the content of {path} with line numbers:". A file longer than 999,999 lines gets an error in place of content: "File {path} exceeds maximum line limit of 999,999 lines." Together these rules are the recommended response when the `view` command of the Claude API memory tool reads a file.